**Picking a hook event for where Claude should see context**

To put information in front of Claude before the first prompt of a conversation, a Claude Code hook should run on `SessionStart` or `SubagentStart`. To have it accompany what the user submitted, the events are `UserPromptSubmit` and `UserPromptExpansion`. To have it sit beside a tool's result, the choices are `PreToolUse`, `PostToolUse`, `PostToolUseFailure`, and `PostToolBatch`. All eight events deliver the text through the same JSON output field, `additionalContext`.